A weekly maintenance report delivered as a GitHub issue is what one example workflow for Claude Code Action is expected to produce. The weekly timing comes from `cron: "0 0 * * 0"` under `schedule:`, which means midnight each Sunday, while `workflow_dispatch:` adds the option of manual triggering. The solutions guide in the anthropics/claude-code-action repository titles this example "Scheduled Repository Maintenance", and the workflow itself is named `Weekly Maintenance`.